Dead ends that go unrecorded can be explored again by a later session. Anthropic's On-Call Kit guards against this with a log format that tabulates every check run, giving each step a result of ✅ or ❌ plus a link. Below the table are four fields named Checked out on paper, Could not verify, Rabbit holes eliminated, and Confidence. The heading above it all takes this form:

```
## {{date}} · Investigation: {{what}} · #{{tag}} · {{thread link}}
```

The kit's `lessons.md` template calls this format the investigation entry.